"We are not giving advisors another dashboard, we are giving them their time back!" is how one partner summed up the result of working with Anthropic, in a statement on the Claude for Financial Advisors page. The same statement assigns three roles by metaphor: the advisor is always the pilot, Anthropic supplies the engine, and the plane that the advisor flies is the partner itself, Dynasty.